Uploading a new plugin version and afterward downloading the plugin's files are two different permissions in Claude Enterprise. The upload falls under a write scope, and the download falls under a read scope that the write scope does not imply. An Enterprise Admin API key doing both therefore needs `write:plugins` and `read:plugins`. Other write and delete scopes behave the same way, apart from `write:ip_allowlist` (its endpoints are in beta), which already includes reading the allowlist.